**How to disconnect one integration without breaking a user's other agent sessions**

This procedure covers vaults in Claude Managed Agents, a beta feature on the Claude API, Claude Platform on AWS, and Claude Models on Google Cloud (Anthropic managed). Requests need the beta header `managed-agents-2026-04-01`. Beta headers give access to experimental features and new model capabilities before they become part of the standard API.

A vault holds one end user's third-party credentials. Suppose Alice's vault contains credentials for two MCP servers, Slack and an issue tracker, and she disconnects Slack. The app starts her sessions like this in the Python SDK:

```python
session = client.beta.sessions.create(
    agent=agent.id,
    environment_id=environment.id,
    vault_ids=[vault.id],
    title="Alice's issue triage",
)
```

1. **Leave the vault active.** After a vault is archived, future sessions that reference it fail, although sessions already running continue. Archiving Alice's vault would break the call above for work that has nothing to do with Slack.
2. **Archive only the Slack credential.**

   ```
   POST /v1/vaults/{id}/credentials/{cred_id}/archive
   ```

   The call purges the secret payload. Credentials are re-resolved periodically, so the archival takes effect in running sessions without a restart.
3. **Expect unauthenticated attempts.** When no credential matches an MCP server's URL, the connection is attempted without authentication and errors if the server requires it.
4. **Handle reconnection with a new credential.** The archived credential's key, here its `mcp_server_url`, remains visible and is freed. If Alice reconnects Slack, a replacement credential can use the same URL. An environment variable credential works the same way with its `secret_name` key.